**True or false: five claims about signing in with Claude**

Each statement concerns signing in with Claude, a Beta Service in which endpoints, parameters and behavior can change.

**1. "An `access_denied` redirect proves that the user said no."**
False. It appears when the person declined and also when they can't approve the request. The app's message should state only that sign-in didn't finish, and should offer a different way to log in.

**2. "Anyone with a Claude account can approve a sign-in request."**
False. Consider a person who belongs solely to Claude Enterprise organizations, one of which has verified that person's email domain. No sign-in request is approvable for them.

**3. "A malformed authorization request might never reach the app's redirect handler."**
True. When a standard authorization request has a missing or invalid parameter, the result is an error page without a redirect. The fix belongs in the app's code.

**4. "OpenID Connect behavior applies without exception."**
False. The flow and the ID token (the signed JWT naming the person) conform to OpenID Connect Core 1.0, and discovery conforms to OpenID Connect Discovery 1.0, with two known differences. The default signing algorithm is ES256 where OpenID Connect's is RS256, and an app has no way to require a new sign-in. Support for pushed authorization requests (RFC 9126) doesn't oblige an app to use them.

**5. "An ID token from a refresh should pass the same `nonce` check as one from sign-in."**
False. It has no `nonce` to check, and `auth_time`, `email_verified` and `amr` are missing as well. The `sub` identifier stays the same. A refresh whose scopes exclude `openid` returns no ID token.